Three months after launching shared browsing, an analyst named Diego is asked whether the feature is helping. The co-browsing guide in the partner-built Zoom plugin (anthropics/knowledge-work-plugins) names five key metrics for Zoom Cobrowse effectiveness: average session duration, issue resolution rate, customer satisfaction (CSAT), time saved versus phone support, and conversion rate, meaning form completion. Its example collects values for a single session and sends them as an analytics event:

```javascript
// Track session metrics
const metrics = {
  sessionDuration: calculateDuration(startTime, endTime),
  issueResolved: true,
  customerSatisfaction: 5,
  formFieldsCompleted: 12,
  annotationsUsed: 8
};

analytics.track('cobrowse_session_completed', metrics);
```

The event is named `cobrowse_session_completed`, and the numbers shown are sample values. Each event records how long the session lasted, whether the issue was resolved, the satisfaction score, the form fields completed and the annotations used.